How many active deals sit at each stage, which ones are at risk through missed milestones or stalled processes, what new mandates or pitches are in the pipeline, and which deals are expected to close this quarter: these four questions look across all deals at once. They are answered in the pipeline summary, part of the Weekly Deal Review step of the deal-tracker skill in Anthropic's anthropics/financial-services investment-banking plugin.